**Sending the user's selections back to Claude (Claude Agent SDK)**

Once the user has answered an `AskUserQuestion` call, the `canUseTool` callback in the Claude Agent SDK delivers the selections by allowing the call with a changed input. That input needs two parts: the original questions, passed through, and the answers. In TypeScript, both go in `updatedInput` on an allow result:

```typescript
return {
  behavior: "allow",
  updatedInput: {
    questions: input.questions,
    answers: {
      "How should I format the output?": "Summary",
      "Which sections should I include?": "Introduction, Conclusion"
    }
  }
};
```

Python's counterpart puts `questions` and `answers` in the `updated_input` argument of `PermissionResultAllow`.